The `max_tokens` limit deserves a fresh look during a move to Claude Opus 5.6, since thinking counts toward it and a low value can cut off a long turn. Recommended starting points are 128,000 for agentic coding or 64,000 for other work at `xhigh` or `max` effort. With limits that high, stream the Messages API response. Java and PHP call the parameter `maxTokens`, and C# and Go call it `MaxTokens`.